"Can we call this settled?" asks the owner of a moving company whose quote assistant was tuned for speed on the Claude API. The recommended setup has one sweep run and one closing run behind it, plus a run in which tweaks were switched off individually. A measured latency search, which compares many speed changes on an eval, asks for three full passes for each result and for the baseline, the current setup. A full pass covers the whole eval, less any tasks set aside, and the final re-run counts as one of the three. A pass run to remove kept changes counts for every configuration it runs. If all three runs here were full passes that included the recommended setup, it meets the standard. With fewer than three, the result is reported as provisional.